The owner of a small physical therapy practice keeps negotiating with an insurer's software and wonders whether insurers would mind if she let software bargain for her too.

Fred Turner, CEO of the employer health insurer Curative, would welcome it. Curative negotiates provider contracts through Gwen, an agent built on Claude, and Turner expects agents on the provider side as well. A large share of the claims disputes Curative receives already appear to be written by agents, and he hopes providers will use agents to negotiate contracts.

His reasoning concerns speed of agreement: "There's a clearing price, and the faster you find the clearing price, everybody can get on with providing care." Provider-side contract negotiation by agents was Turner's hope as of November 2026, while the agent-written disputes were something Curative appeared to be seeing already.